The preserved-thinking prefix check on the Claude API examines thinking blocks that a request sends back, comparing them with the conversation that produced them. It has no earlier thinking to reject when a developer sends only their own summary and the next instruction, combined in one user message, because such a request carries none. On models that run the check, such as Claude Fable 5.1, thinking that Claude produces from that point onward is valid.